A test session launched from the Claude Console's inline session runner supports two activities: sending messages to the agent and watching the event stream. Both take place without leaving the page on which the Claude Managed Agents agent was configured. The runner is part of Console, whose agent builder is in beta on every model.